# Design note: which Claude Enterprise visibility settings can be reversed

**Question.** Of the three visibility pieces in a Claude Enterprise rollout, which need agreement up front and which can be adjusted later?

**Compliance API.** This is the record that carries conversation content and audit log events. It is a toggle plus a destination, and both can be changed at any time. An organization with no review process and none planned may leave it off for now, writing down the condition that will turn it on. The toggle is reversible, but the period while it was off has no content record to draw on when questions about it arrive.

**OpenTelemetry export.** This sends usage patterns and performance data to an observability stack, and on some surfaces conversation content too. It is optional, and its switch and destination can also be changed at any time. One default deserves a check when the export is routed: Claude Cowork includes prompt content in its export by default, which can be filtered in the collector if policy requires. Telemetry shows how the surfaces are running, and the Compliance API remains the record to rely on for content.

**Retention.** This organization-wide setting controls how long conversation content is kept before deletion, and it differs in kind from the other two. The number itself moves freely. The content that it deletes does not come back. Moving to a shorter window after rollout wipes history that members accumulated under the longer one.

**Decision.** Treat the Compliance API and telemetry as adjustable routing choices. Treat retention as the hard-to-reverse one, and agree on the window a single time, before members build up work under it.